A hotel booking bot worked until its developer switched the model to Claude Sonnet 5.6. Now every request that insists on an availability check fails with a 400:

```
tool_choice: type "tool" and "any" are not supported for this model.
```

The request uses forced tool use, meaning a `tool_choice` of `{"type": "any"}` (Claude must use at least one tool) or `{"type": "tool", "name": ...}` (Claude must use the named tool). Eight models reject both values with this error: Claude Fable 5.2, Claude Mythos 5.2, Claude Fable 5.1, Claude Mythos 5.1, Claude Opus 5.6, Claude Opus 5.5, Claude Sonnet 5.6, and Claude Sonnet 5.5.

To get the bot working on Claude Sonnet 5.6, the developer sends `{"type": "auto"}`, tells Claude in the prompt to use the availability tool, and retries when no call comes back.